**If a ticket mentions an LLM, does claude-for-legal's launch-watcher give it a specific label, or is it just listed with the rest?**

It gets a specific label. The launch-watcher agent in the Product Counsel Plugin is instructed to mark any ticket that matches its AI governance triggers, meaning keywords such as "LLM", "machine learning" or an AI vendor name, with this flag:

```
⚠️ AI component detected — needs AI governance triage before launch review.
```

The wording tells product counsel the order of work for that ticket: AI governance triage should come first, ahead of the launch review.